**Q: Out of curiosity, do social networks like Facebook or TikTok have cookies on claude.ai? How long do they stick around?**

Yes. Anthropic lists targeted marketing cookies from Facebook, Reddit and TikTok, among other companies, on anthropic.com and claude.ai.

Facebook has two: `_fbc` lasts 2 years and `_fbp` lasts 90 days. Reddit also has two, `_rdt_uuid` and `_rdt_cid`, each with a lifespan of 1 year. TikTok's single cookie, `_ttclid`, lasts 90 days. Among these five, `_fbc` is the longest-lived.

All five are third-party cookies in Anthropic's marketing category, which is not necessary to deliver Anthropic's Services.